`claude plugin enable <plugin> [options]` is the Claude Code shell command that turns a disabled plugin back on. It runs from a shell or script, outside a Claude Code session. Given only a plugin name, it re-enables the plugin wherever it is declared:

```bash
claude plugin enable formatter
```

The confirmation names the scope (the settings file written to) that the command detected: `Successfully enabled plugin: formatter (scope: project)`. In a terminal, Claude Code drops the word `Successfully` from that line; the word stays when stdout or stderr isn't a terminal.